Provenance accompanies every row of the correlation table in the example merge-queue reference in Anthropic's On-Call Kit (anthropics/oncall-kit). Each row notes how many times its pattern was seen and lists the incident IDs, which are fictional, as in "seen 2×: INC-109, INC-121". A weakly supported row is flagged "unverified." For known causes, the reference gives one instruction: check `lessons.md` for entries tagged `#merge-queue` before theorizing.